**I remember Anthropic putting a speed multiplier on Lovable, the app-building startup. Was it 20x?**

Yes. The headline of Anthropic's customer case study on Lovable reads "Lovable helps anyone create software 20x faster with Claude." That figure is the headline's claim, and it is framed around anyone who wants to create software. Lovable is a startup whose product turns a plain-language description of an app into production-grade software, which users then refine through conversation. Anthropic lists the Claude Platform as the product that Lovable uses.